**Q: Which content block type holds an uploaded file in a Claude message, and what's the exact property name in C#? I keep guessing at the casing.**

Use a `DocumentBlockParam`. Its `Source` is a `FileDocumentSource`, and the property is `FileID`, with both letters of ID in capitals. Set it to the `ID` of the `FileMetadata` that `client.Files.Upload` returned, called `meta` here:

```csharp
new UserMessageParam
{
    Content = new List<ContentBlockParam>
    {
        new DocumentBlockParam { Source = new FileDocumentSource { FileID = meta.ID } },
        new TextBlockParam { Text = "Summarize this document." },
    },
}
```

The document block comes first in the `List<ContentBlockParam>`, followed by a `TextBlockParam` with your prompt. The whole `UserMessageParam` goes into `Messages` on `MessageCreateParams`. The Files API needs Anthropic C# SDK 12.41.0 or later and no beta header.